The Model Context Protocol (MCP) Antitrust Policy allows the project to establish standards, technical requirements and specifications, which it collectively calls "requirements". It sets two limits on participants. They shall not enter agreements that prohibit or restrict any participant from establishing or adopting other requirements. They also shall not make any effort, directly or indirectly, to prevent a firm from manufacturing, selling or supplying a product that does not conform to a requirement.